`CLAUDE_SESSION_INGRESS_TOKEN_FILE` is the absolute path to a per-session file in a Claude Code self-hosted environment (public beta on Team and Enterprise plans). The file holds the current session JWT and stays fresh across token refreshes. Shell subprocesses read it to build their `Authorization` header when downloading attachments the user added to the session. A wrapper script that ends with `exec "$CLAUDE_RUNNER_CLAUDE_BIN" "$@"` preserves the variable automatically. A wrapper that rebuilds the child's environment must carry it over, or attachment downloads silently stop working.